**What a Contributor Owes After Submitting: The k12-teacher-skills CLA**

The k12-teacher-skills project on GitHub, owned and managed by Anthropic, PBC, holds the source code and evaluation framework for the agent skills included with Claude for Teachers. Anthropic must have a signed Contributor License Agreement (CLA) on file from each contributor, and the individual form is the Individual Contributor License Agreement v2.2. In it, a "Contribution" is an original work of authorship, including modifications or additions to an existing work, that the contributor intentionally submits to Anthropic for inclusion in, or documentation of, its products.

Section 6, titled Support and Warranties, limits what is expected of the contributor in two ways. The first concerns support. A contributor is not expected to support their Contributions, except to the extent they want to, and the agreement names three options: support for free, support for a fee, or no support at all.

The second concerns warranties. Contributions are provided on an "AS IS" basis, without warranties or conditions of any kind, either express or implied. The disclaimer covers, without limitation, warranties or conditions of title, non-infringement, merchantability, or fitness for a particular purpose. It applies unless applicable law requires otherwise or something else has been agreed to in writing.

Section 8, titled Notification, places a duty on the contributor. Elsewhere in the agreement the contributor makes representations, for example that they are legally entitled to grant the license (Section 4) and that each Contribution is their original creation (Section 5). Under Section 8 the contributor agrees to notify Anthropic, PBC of any facts or circumstances they become aware of that would make these representations inaccurate in any respect.